The `messages` array needs care on Claude Mythos 5.2 when your own code builds it. Keep the history append-only, adding new turns without editing earlier ones, which also keeps the prompt cache warm. Pass each `thinking` block back unchanged on every turn, including blocks that are empty. Before migrating, run the test for edits to earlier turns against `claude-mythos-5-2`, and fix every `prefix_binding_mismatch` entry that it reports.